A rising count of Claude-assisted commits shows throughput, and throughput should not be mistaken for success. The measure that really counts is the problem the team set out to solve; throughput is one metric, though given the right alignment it can speed up solving that problem. This caution came from Fiona Fung, who spoke about running an AI-native engineering org at Code w/ Claude SF 2026 as Director of Engineering for Claude Code and Claude Cowork, and it was aimed at engineering leaders who watch Claude-assisted commits climb.